`api_actor` is the label that ties a Plugins API write to its credential. The Plugins API manages plugins for Claude Enterprise organizations only, and its writes are recorded on the organization's Compliance API Activity Feed. Each entry is attributed to the API key that made the call, and the actor carries that key's `apikey_` ID. One exception applies: a write that changes no field or setting records nothing on the feed.